A law student preparing a skill for Claude for Legal knows that part of it relates to someone else's trademark, and he also has a template a classmate wrote. Section 5, Original Creation, of the project's Individual Contributor License Agreement v2.2 with Anthropic, PBC bears on both. He represents that each of his Contributions is his original creation, and section 5 points to section 7 for submissions on behalf of others, which is the route for the classmate's template. He also represents that his submissions include complete details of any third-party license or other restriction, including related patents and trademarks, of which he is personally aware and which is associated with any part of his Contributions. Because he knows of the trademark, he describes it fully when submitting.